`ant models list` comes first in the sequence for clearing a 401 from the `anthropic` Ruby gem (through at least version 2.22.0) when the client relies on an `ant` CLI sign-in to the Claude API. The command renews the sign-in. Should it fail, the second step is a fresh sign-in with `ant auth login`. A 401 that continues calls for a third step: check whether `ant` and the gem are reading different folders, which is where `XDG_CONFIG_HOME` comes in.